`the worker host must make this mount path writable`, logged together with `cannot create the memory store's folder`, points to a permissions problem on a self-hosted Claude Managed Agents (beta) worker host. The user that the worker runs as cannot create directories under `/mnt/memory`. Create that directory and `chown` it to the worker's user. macOS hosts are the exception: they follow their own host preparation steps instead.